Stakeholder alignment, as Anthropic's Enterprise AI Transformation Guide for Life Sciences defines it, means securing support from several groups, among others. Executive leadership (CEO, CFO, COO) controls resources and sets strategic priorities. Scientific leadership (CSO, VP of R&D, Head of Computational Biology) understands research realities and influences scientific teams. Clinical and regulatory leadership (VP of Clinical Operations, Head of Regulatory Affairs, Head of Clinical Data Management) owns the path to submission. IT leadership (CIO, CISO) manages technical infrastructure and security. Compliance and quality teams ensure Good Practice (GxP) and regulatory adherence.